Spreadsheet handling comes ready-made from Anthropic for agents in Claude Managed Agents (beta), as do skills for Word files, slide decks and PDFs. You ask for one by its name. For Excel, add this entry to the `skills` array when defining the agent:

```json
{"type": "anthropic", "skill_id": "xlsx"}
```

Replacing the `skill_id` value with `"docx"`, `"pptx"` or `"pdf"` selects the Word, PowerPoint or PDF skill, while `type` stays `"anthropic"`.